Which condition takes precedence at the session level when a multiagent Claude Managed Agents session has reached its budget cap while one thread is waiting on a tool ask? The tool ask does, so code should not expect the session-level budget signal in that case. With no such ask pending, a pause of the entire session at the cap produces a `session.status_idled` webhook, and the `session.status_idle` event on the stream reports `budget_reached` as its `stop_reason`.